The `/claude-for-msft-365-install:consent` command instructs Claude to print the Entra SSO admin consent URL for the Claude Office add-in. Claude is also told to say that the URL should be opened in a browser where a Global Admin for the tenant is signed in. The admin then sees a permissions screen that lists what the add-in reads: user profile and extension attributes. Clicking Accept leads to a confirmation page reading "Admin consent granted, you can close this tab."